Arriving at `platform.claude.com` already signed in to the new Anthropic organization is the goal of the last setup step for Claude Models on Google Cloud (Anthropic managed). Google Cloud verifies your IAM access and then performs the browser redirect. You trigger this from the Claude page in the Google Cloud console, where an active organization causes the button to read **Open Claude Console**.